An application running on a Haiku model can ask for schema-following responses if its ID is `claude-haiku-5-5` or `claude-haiku-4-5-20251001`. With Sonnet, the qualifying IDs are `claude-sonnet-4-6`, `claude-sonnet-5`, `claude-sonnet-5-5` and `claude-sonnet-5-6`. Opus has seven: `claude-opus-4-5-20251101`, `claude-opus-4-6`, `claude-opus-4-7`, `claude-opus-4-8`, `claude-opus-5`, `claude-opus-5-5` and `claude-opus-5-6`. All of these models support structured outputs on Claude Platform.